**Decision guide: which web and code tool versions to declare on the Claude API**

Claude's web search, web fetch and code execution tools are all versioned by a date in the `type` string. Four questions settle the choice.

*Do you want search results filtered before they occupy context?* That capability is called dynamic filtering: Claude runs its own code over the results first. It arrived with `web_search_20260209` and `web_fetch_20260209`, continues in later versions, and works on Claude 4.6 and later models, including Fable and Mythos. The alternative, `web_search_20250305`, remains available but does no dynamic filtering.

*Does filtering require the code execution tool?* It does not. With web tools dated `_20260209` or later, the filtering activates automatically. Leave out `code_execution` if filtering is all you need, and send no beta header for it.

*Does your application have its own use for code execution?* Data analysis, file processing and visualization are such uses. In that case declare the tool, and choose `code_execution_20260120` or later, because the API rejects older code execution versions when they accompany web tools dated `_20260209` or later.

```json
{
  "tools": [
    { "type": "web_search_20260318", "name": "web_search" },
    { "type": "code_execution_20260120", "name": "code_execution" }
  ]
}
```

*Must a fetch skip cached content?* Web fetch has a cache, and `web_fetch_20260309` and later versions accept `use_cache: false` to go around it. Reserve that setting for two situations: the user asks for fresh content, or the page changes quickly.